**Q: Am I right that the Zoom Video SDK for Windows has a callback telling me which participant agreed to be recorded?**

Yes. The callback is `onUserRecordingConsent(IZoomVideoSDKUser* user)`, which you override in your `IZoomVideoSDKDelegate` subclass, the class that receives SDK events. It reports a user who gave recording consent, passed in as an `IZoomVideoSDKUser*`. In the cloud recording example from the partner-built Zoom plugin in the anthropics/knowledge-work-plugins repository, the override simply logs who consented. It gets the name with `user->getUserName()` and prints it through `std::wcout` after a wide string literal:

```cpp
void onUserRecordingConsent(IZoomVideoSDKUser* user) override {
    std::wcout << L"User gave recording consent: " 
               << user->getUserName() << std::endl;
}
```